**Q: A teammate says the AWS `gateway.yaml` for Claude apps gateway is full of passwords. I see a `client_secret` field, so is he right?**

He's mistaken about the example file: it holds references, and no secret values. Each credential is resolved when the gateway boots, using one of two expansion forms. `${VAR}` reads an environment variable, and the ECS track uses it:

```yaml
oidc:
  client_secret: ${OIDC_CLIENT_SECRET}
session:
  jwt_secret: ${GATEWAY_JWT_SECRET}
store:
  postgres_url: ${GATEWAY_POSTGRES_URL}
```

`${file:...}` reads a file, and the EKS track uses that form with secrets mounted under `/secrets`, as in `${file:/secrets/jwt-secret}`, `${file:/secrets/oidc-client-secret}` and `${file:/secrets/postgres-url}`. The snippet shows only the credential lines. Anthropic offers this AWS configuration as a working example rather than a supported production deployment.